**Wide tables, code blocks and images in Claude Code fullscreen**

Fullscreen gained two display features on December 21, 2026, in Claude Code 2.1.354, and third-party providers were excluded from both. Images appeared as thumbnails in the transcript for users of iTerm2 3.7.9 or later, though not in tmux. Wide tables and code blocks became scrollable sideways with the mouse. Users who prefer that content wrapped set `CLAUDE_CODE_HORIZONTAL_SCROLL=0`.